**Q: I've heard a startup can build a real go-to-market function without a big team. Does Anthropic's Founder's Playbook back that up?**

It does. The guide, writing about the Scale stage, says the go-to-market (GTM) function doesn't have to be large to be effective, and that the same AI infrastructure that built the product can bootstrap bringing it to market. It also spells out what a legitimate GTM motion requires. New systems and processes are one part. The other part is a brand voice and a story for how the company talks about its product. Anthropic's guide says a startup at this point needs that voice and story to reach individual new users as well as entire audiences like investors and enterprise buyers.